**Q: A teammate added a meeting-booking prompt to our MCP server. What do I type in Claude Code to use it?**

Type `/` to open Claude Code's list of commands and find the prompt, which is the saved message your MCP server offers. Pick it with the Tab key, which fills in the prompt's full name. Then type the argument value after the name and press Enter.

For a server connected under the name `rooms` with a prompt called `book_team_meeting`, the list shows `/rooms:book_team_meeting (MCP)`, and the finished line with a date looks like this:

```plaintext
/mcp__rooms__book_team_meeting 2027-03-01
```

Here `2027-03-01` is the value for the prompt's date argument. A value that contains a space needs quotes around it.